Habit trips up a developer on a furniture-assembly helper. After a morning of starting request objects in the Anthropic Java SDK with `builder()`, he tries the same on the class that represents a content block for Claude, and the method isn't there.

`ContentBlockParam` is a union type, and unions in this SDK follow a different pattern from classes like `MessageCreateParams`. Most request and response classes provide a builder plus `toBuilder()`, which converts an instance back into a builder for making a modified copy. A union provides neither. An instance comes from one of the union's static methods instead, and `ContentBlockParam.ofText()` is one example. So the assembly helper should call the static method on the union class itself. Enum-like classes such as `Model` also lack both a builder and `toBuilder()`; for those, the SDK offers constants like `Model.CLAUDE_OPUS_5_6`, and `of()` for a value without a constant.